Nadia set up an "Interns" role at her design agency in a hurry. She named it, picked a few features on the first screen, clicked through the rest and saved. A week later she finds interns using connected tools she never meant them to have.

On Claude Enterprise plans, the default settings for new custom roles are permissive. A new role, for instance, starts with every connector at "Needs approval," a level at which every tool on the connector is available once the member confirms the call. Whenever an admin creates or modifies a role, the settings on each tab should be confirmed to avoid granting unintended permissions.

Nadia reopens the role under Organization settings > Roles and reviews Capabilities, Permissions, Connectors and Models in turn, setting unwanted connectors to "Blocked" before she clicks "Save."